**Assuming the ticket classifier is exempt**

A help-desk product for hotel chains routes tickets in two stages. A Claude model with no data retention requirement sorts each ticket, and Claude Fable 5.2 drafts the reply. Both stages share one workspace. On the architecture diagram, the developer drew the sorting stage outside the new storage arrangement, reasoning that a model without a retention requirement would be skipped.

The diagram needs a correction. When Enterprise Frontier Safeguards (EFS) has taken effect for a Claude Platform workspace, it reaches every model called there, and models that don't require data retention get no exemption. EFS is the beta Zero Data Retention option that writes Sealed Safety Data to a bucket the customer owns.

If the sorting stage should stay outside EFS, it needs a separate workspace. No protected health information (PHI) may go to the EFS workspace.